Six phrases serve as triggers for Zoom Contact Center web work in the partner-built Zoom plugin from Anthropic's knowledge-work-plugins repository. They are "contact center web", "zcc web sdk", "getengagementcontext web", "onengagementcontextchange", "contact center smart embed" and "zcc-init-config-request". All six are declared by one skill, whose header also flags it as not user-invocable:

```yaml
name: contact-center/web
user-invocable: false
```

The `name` field shows which skill owns these triggers: contact-center/web.